**YouTrack plugin for Claude: requirement**

The YouTrack plugin, which connects Claude to YouTrack for work on issues, time logging and knowledge base articles, comes with a stated prerequisite. Its Claude marketplace listing reads: "Requires automatic OAuth client registration in YouTrack." The requirement sits on the YouTrack side of the connection, and the kind of OAuth client registration it names is the automatic kind.